**Before I run this: if I POST just one new range to the IP allowlist, my understanding is that the existing ranges get wiped. True?**

True. The Claude API's Replace IP Allowlist endpoint, one of the beta Organization endpoints, swaps the organization's allowlist for the new list in one atomic write, and any range the request leaves out is removed:

```
POST /v1/organizations/ip_allowlist
```

To add a range while keeping the others, send the complete list with the new range included. You can read the current list first with `GET /v1/organizations/ip_allowlist`. The replace call changes only the list's contents: it does not turn enforcement on or off.